Four of the nine chapters in Anthropic's prompting course for Claude on Amazon Bedrock are grouped between the Beginner and Advanced material. In order, they are Separating Data from Instructions (4), Formatting Output & Speaking for Claude (5), Precognition (Thinking Step by Step) (6) and Using Examples (7). The table of contents of the Prompt Engineering Interactive Tutorial - Bedrock Edition labels this group Intermediate.